# How to Upload Prospects to FINNY from Claude

The FINNY connector in the Claude marketplace can add a list of prospects to a user's FINNY account. The process, as FINNY's marketplace listing describes it, places a preview and an approval before any upload.

1. **Ask for the upload.** Give Claude the prospect list and ask in plain language for it to be uploaded to FINNY.
2. **Read the preview.** According to the listing, Claude previews the list first. The preview separates the rows that FINNY can use from the rows that it cannot.
3. **Approve.** The listing states: "Nothing is uploaded until you approve." A list that has only been previewed has not been sent into FINNY as an upload.
4. **Check on it afterward.** The connector lets users follow the progress of their recent uploads, so you can ask Claude how an upload is going.

The connector provides seven tools in total. Three of them have names that refer to uploads:

- `preview_prospect_upload`
- `upload_prospects`
- `get_upload_status`

Previewing and uploading appear as two separately named tools, in line with the preview-then-approve order described above. The remaining four tools have names that refer to campaigns and to the FINNY help center:

- `list_campaigns`
- `get_campaign_performance`
- `search_help_center`
- `get_help_article`